**Q: I'm parsing responses that use the browser toolset in the Claude beta Messages API. What does one of its tool calls look like?**

Every browser action arrives as a `tool_use` block with the same outer fields. `type` is `"tool_use"`, `id` is a string, and `name` names the action, such as `"scroll"` or `"key"`. `toolset_name` is always `"browser"`. The `input` object is the part that changes from one action to the next. An optional `caller` field, of type `BetaToolUseCaller`, records which party invoked the call: the model directly, or a server tool on its behalf. A call to the `wait` action, with a placeholder `id`, has this shape:

```json
{
  "type": "tool_use",
  "id": "example_1",
  "name": "wait",
  "toolset_name": "browser",
  "input": { "duration": 2 }
}
```